**The branch was pushed, but no pull request exists**

A Claude Managed Agents session can fix a bug in a mounted repository, push the branch through `bash`, and still have no means of opening a pull request. The cause is that a `github_repository` mount only gives the agent the repository as files. To close the gap, add the GitHub MCP server to the agent config. With that server declared, the work runs in this order:

1. Change the files in the mount.
2. Push the branch using `bash`.
3. Open the PR with the MCP tool `create_pull_request`.